Self-hosted Claude Managed Agents requires access that you request from your Anthropic account team. Some people have no need to make a new request, because they belong to a Claude Console organization that was already given access. In that case, sign in to the Claude Console at platform.claude.com and switch to the organization that has it.